**Questions and answers: how Balyasny Asset Management decides what to trust**

These answers summarize the views of Charlie Flanagan, Chief AI Officer of the investment firm Balyasny Asset Management (BAM), from an interview Anthropic published on September 17, 2026.

*What did BAM do with a surprisingly good evaluation result?*
It treated the result as a potential evaluation issue. Claude Fable 5 succeeded on a set of economics problems that no earlier model in BAM's testing had completed successfully. The firm ran the evaluation again, checked the task and scoring logic independently, and went over the result with Anthropic. Only then did it conclude that the improvement was real.

*Who uses Claude Fable 5, and for what?*
As of the interview, BAM's investment teams used it as their go-to frontier model for systematic and coding work. The firm gives them guidance on when to use Fable 5 and when to use other models, based on efficiency and cost.

*Is picking the right model enough for safety?*
Flanagan said safety is a product and operating-model question, not a one-time model-selection exercise, and that BAM does not assume the model itself is the control. The firm surrounds the model with approved data boundaries, least-privilege access (only the access that is needed), tool-level permissions, logging and traceability, human review for material outputs and clear escalation paths for edge cases. Adversarial and failure scenarios are tested before access widens.

*Does governance matter less as agents improve?*
He argued the opposite. Agents that can take longer-running, multi-step actions raise the importance of governance.

*What does he recommend to other companies?*
Every enterprise, he said, should be working out a strategy for moving toward a hosted-agent model, which permits enterprise management and enforcement while maximizing what agents can do for users.